**Worked example: assessing a system kept in Subversion**

Suppose a team runs the `modernize-assess` command of the code-modernization plugin for Claude Code on a system named `billing`, adding the `--show-secrets` flag after the name. The code sits in `legacy/billing`, the working folder has a `.svn` directory and no git repo, and the team can supply batch logs. The command's instructions lead Claude through the case as follows.

The batch logs count as telemetry, so Claude computes each domain's p99/p50 variance, which compares the 99th-percentile runtime with the median. Whichever domain has the highest variance is called out as the operational risk of `billing`.

Next, Claude compares the behavior of the code with the statements in the README, docs and comments. It lists the top 5 behaviors or subsystems that someone new to `billing` would need explained.

Assume the security scan found a hardcoded password. Claude checks for `.svn`, `.hg` and `CVS` as well as git, because a `.gitignore` protects nothing under another version control system. With no git repo present, it refuses `--show-secrets` even though the team asked for it. It writes the credential inventory, `SECRETS.local.md`, to `~/.modernize/billing/` and tells the team where the file is and why.

The recommendation then names a command. If `billing` should move to a newer version of the same technology or its supporting platform, the route is `uplift`. A rewrite in another technology, done piece by piece, would route to `transform`, and a rebuild on a new architecture would route to `reimagine`.